**Where the guided setup of the Sentry autofix quickstart comes from**

Getting the Sentry autofix quickstart (`anthropics/claude-quickstarts`, `managed-agents/sentry-autofix`) configured is a guided conversation in Claude Code, and three files make it work. The complete walkthrough, a table for debugging and suggested extensions are written in `CLAUDE.md`. Enabling Sentry's plugin for Claude Code for this project only, at project scope, is the job of `.claude/settings.json`. Installing or updating that plugin and then opening the guided setup is done by running one script:

```bash
./start.sh
```